A Python 3.9 floor is any declaration that a project still supports or tests Python 3.9. It conflicts with version 1.x of the `anthropic` Python SDK, which needs Python 3.10 or newer. During an upgrade from 0.x, the floor appears as `requires-python`, `python_requires`, `python-version`, `py39` or `3.9`.

```toml
requires-python = ">=3.9"
```

The places to search are manifests, CI config, `tox.ini`, `noxfile.py`, `.python-version` and the `Dockerfile`. Raising the floor is the project owner's decision and should not be a silent edit.